**Our build lead wants exact coordinates before approving a new library. What group, artifact and version do I give her for Anthropic's Java SDK, and does it include Claude Managed Agents?**

Give her groupId `com.anthropic` and artifactId `anthropic-java`. Anthropic's Managed Agents guide for Java uses version `3.24.0`, and the Maven entry looks like this:

```xml
<dependency>
    <groupId>com.anthropic</groupId>
    <artifactId>anthropic-java</artifactId>
    <version>3.24.0</version>
</dependency>
```

That artifact contains the Claude Managed Agents bindings. In the Java client they sit under the beta namespace, so you reach them through `client.beta().agents()`, `client.beta().environments()` and `client.beta().sessions()`. Related model classes come from packages such as `com.anthropic.models.beta.environments`.